Tagging a ClickUp task from Claude uses `clickup_add_tag_to_task`, while attaching a file to a task uses `clickup_attach_task_file`. For discussion on a task, `clickup_get_task_comments` fetches the comments and `clickup_create_task_comment` posts a new one. The Claude marketplace lists these four among the tools of the ClickUp connector, which links AI agents like Claude to a user's ClickUp workspace.